Every request is checked with Anthropic's servers, and the organization's credentials are attached to the ones that are allowed: this is how requests from self-hosted Claude Code sessions to an organization's services are processed when they pass through the self-hosted Agent Proxy for Claude Code, a beta feature that Anthropic announced on December 18, 2026.